# Researching a codebase in a separate agent with Claude Code

To have Claude Code investigate a topic in a codebase apart from the main conversation, write the research steps as a skill and hand them to an agent built for exploring code. The steps (find files with Glob and Grep, analyze them, summarize with file references) serve as the agent's assignment. Two frontmatter lines, `context: fork` and `agent: Explore`, make this happen:

```yaml
---
name: deep-research
description: Research a topic thoroughly
context: fork
agent: Explore
---

Research $ARGUMENTS thoroughly:

1. Find relevant files using Glob and Grep
2. Read and analyze the code
3. Summarize findings with specific file references
```

This pattern is a forked skill running on the Explore agent.